**`subject_prefix` for repo `acme/support-bots`, job uses `environment: agents-prod`, runs `ant apply`. Value? Anything else to lock down?**

The value to match is `repo:acme/support-bots:environment:agents-prod`. When a GitHub Actions job names an environment, its identity token's `sub` claim takes the form `repo:<owner>/<repo>:environment:agents-prod`, and the Workload Identity Federation rule's `subject_prefix` has to match that claim.

Two more settings belong with it. Enable the federation rule for a single workspace, the one recorded in `claude-lock.json` (the lockfile where `ant apply` tracks the Claude API resources it created). With one workspace on the rule, the token exchange needs no workspace ID. Then protect the `agents-prod` environment in GitHub by adding required reviewers and limiting it to `main`.